The reg-gap-analysis skill in Anthropic's ai-governance-legal plugin (anthropics/claude-for-legal) puts research ahead of the gap analysis itself. Claude is told to research the currently operative AI regulatory regimes for the jurisdictions in the user's footprint. For each regime it identifies six things: scope, applicability thresholds, risk-tier definitions, substantive obligations, enforcement mechanism, and effective dates. The analysis is then to be built on those researched requirements and not on hardcoded reference tables.